**How a crash can send conversation text to Microsoft**

Conversation text or a credential can leave a Windows device inside a memory dump. The conditions are that Windows sends optional diagnostic data on that device and that Claude Desktop on third-party (3P) hangs or crashes. Windows can then upload the dump to Microsoft, even where the administrator applied the Locked down security profile, the strictest example set of configuration keys. The mechanism is Windows Error Reporting, and excluding the app from it blocks the upload.